**Benchmarks, please: cached versus uncached cost, by Claude model.**

These are Anthropic's internal, directional figures for prompt caching. On SWE-bench Pro, at default effort, a task without caching cost 3.3 times as much in tokens on Claude Opus 5.5 and 3.1 times as much on Claude Sonnet 5.5. On DeepResearch Bench II, the cost per task was:

| Model | Without caching | With caching |
| --- | --- | --- |
| Claude Fable 5.1 | $40.58 USD | $5.64 USD |
| Claude Sonnet 5.5 | $5.13 USD | $1.05 USD |

The DeepResearch Bench II runs read 89% to 93% of their input tokens from the cache. Your own saving depends on how many turns your tasks take, so measure it.